**Where's the SDK method for `cost_report`?**

*Our finance job calls Anthropic's `/v1/organizations/cost_report`. I'm porting it to the SDK and can't find the method. Was the endpoint removed?*

It's still supported, but no SDK method exists for it. The Admin API's two older reports, `GET /v1/organizations/usage_report/messages` and `GET /v1/organizations/cost_report`, are legacy and are not in the Anthropic SDKs. Call them with raw HTTP, shown here with an Admin API key in `ANTHROPIC_API_KEY` (authentication only, with report parameters omitted):

```bash
curl https://api.anthropic.com/v1/organizations/cost_report \
  -H "x-api-key: $ANTHROPIC_API_KEY"
```

For usage and cost data through the SDK, there is the Usage and Cost Analytics API at `client.beta.organization.analytics.usage` and `.analytics.cost`, which serves Console and Claude Enterprise organizations.